To put a person in a particular workspace, see who is in it, change a membership or end one, use the workspace members resource of the Claude Admin API. The verbs are `add`, `list`, `update` and `remove`. They run from a terminal as `ant beta:organization:workspaces:members add|list|update|remove` and in Python as methods of `client.beta.organization.workspaces.members`. HTTP requests go to `/v1/organizations/workspaces/{id}/members`, a different path from the organization-wide members at `/v1/organizations/users`.